**`createStreaming(params)` and the meaning of a "chunk"**

`createStreaming`, called on `messages()` in the Anthropic Java SDK, requests a Claude message as a stream. It takes a `MessageCreateParams` object and delivers the response in "chunks", each one a `RawMessageStreamEvent` from `com.anthropic.models.messages`. Your code can process any chunk individually as soon as it arrives, so there is no waiting for the full response. `IO.println` below is JDK 25 style; on an earlier JDK, use `System.out.println`.

```java
try (StreamResponse<RawMessageStreamEvent> streamResponse = client.messages().createStreaming(params)) {
    streamResponse.stream().forEach(chunk -> {
        IO.println(chunk);
    });
}
```